A platform engineer at a ticketing startup has an admin script that happily lists members and workspaces using an `sk-ant-admin...` key. When she extends it to create a machine identity for a deploy job, the request is rejected, though the key has not changed.

The cause is the credential type. In Claude Platform's Admin API, the endpoints for service accounts, federation issuers and federation rules are OAuth-only. They require an `org:admin` bearer token and do not accept an API key.

She gets a token by logging in through the `ant` CLI under a dedicated profile:

```bash
ant auth login --profile admin --scope "org:admin" --base-url https://api.anthropic.com
ant profile set base_url https://api.anthropic.com --profile admin
unset ANTHROPIC_BASE_URL
export ANTHROPIC_AUTH_TOKEN=$(ant auth print-credentials --profile admin --access-token)
```

When both `ANTHROPIC_API_KEY` and `ANTHROPIC_AUTH_TOKEN` are set, the SDK and CLI use the API key, so she unsets the key first. Tokens are short-lived; on a 401 she re-runs the export.